One-time setup of the docker-memory demo in Anthropic's claude-quickstarts repository runs from the demo's directory. `ant apply .` creates the memory store, the self-hosted environment and the agent, and records their IDs in `claude-lock.json`. After copying the example env file, you mint a key for that environment in the Console (Environments, then the environment, then Keys) and set it as `ANTHROPIC_ENVIRONMENT_KEY` in `.env`. Finally `./start.sh` builds the image and is left running to poll for sessions.

```sh
ant apply .
cp .env.example .env
# set ANTHROPIC_ENVIRONMENT_KEY= in .env
./start.sh
```